**Are Agent SDK hooks only for tools? I want to react to sessions, prompts and compaction too.**

I had the impression that hooks meant "before and after a tool runs" and nothing more.

They cover much more. The `HookEvent` type in the TypeScript Agent SDK, which lists the available hook events, has ten values for sessions, prompts and turns: `SessionStart`, `SessionEnd`, `Setup`, `UserPromptSubmit`, `UserPromptExpansion`, `Stop`, `StopFailure`, `Interrupt`, `Notification` and `MessageDisplay`.

Compaction has its own pair, `PreCompact` and `PostCompact`, and model switching has another, `PreModelSwitch` and `PostModelSwitch`. Every one of these events has a matching input type in the `HookInput` union, such as `SessionStartHookInput`, `InterruptHookInput` or `PostCompactHookInput`.